The reorder-policy skill of StockPilot, the example inventory agent in Anthropic's Code with Claude 2026 Workshop W5, includes an instruction for incomplete passes. If Claude cannot action every at-risk SKU (stock-keeping unit) in one pass, it is told to report how many it handled and how many remain. It must also list the IDs of the remaining SKUs, so that the next run picks them up.